**Proper uses of `"drop_block"`**

`prefix_mismatch_behavior: "drop_block"` (Claude API, beta `thinking-binding-controls-2026-08-01`) drops preserved `thinking` blocks whose preceding conversation changed. It suits three situations: measuring, serving as a recorded stopgap while an edit gets fixed, and a planned drop such as after a summary your code wrote. It should not stay on to hide a change your code keeps making. Run evals on your own workload before depending on it, and count the responses in each session whose `input_transformations` contains a `prefix_binding_mismatch` entry.